An automotive renderer named Celia wants to drop an old tinted glass material from her car scene. Her usual method is to delete it, render, and see what looks wrong, which misses uses buried in node setups.

Asking first is possible with the Blender connector, which gives Claude Desktop access to the open scene through Blender's Python API. Claude can list everything in the file that uses a given object or material and say what depends on it before anything changes:

```
List everything in this file that uses the "Glass_Tinted" material, including objects, node groups, and Geometry Nodes setups. Tell me what would break if I removed it.
```

The same approach fits an object she plans to change or delete. Blender has to run on the machine where Claude Desktop runs.